When a ticket-routing agent at a software help desk misfiles a request, the on-call engineer pastes a link to the run in team chat and adds directions like "scroll about two thirds down." Colleagues waste minutes hunting for the right spot.

The Claude Console lets a link point at one moment in a Claude Managed Agents session (beta on the Claude API and Claude Platform on AWS). Take the session's URL and append this query string, replacing the placeholder with the ID of the event in question:

```
?event={event_id}
```

The resulting link opens the session viewer at that specific event, so the scrolling directions become unnecessary. If the help desk's own logs record event IDs, its alerts can build such links by appending the parameter to the session URL. Recipients must be Developers or Admins, since the session viewer is accessible only to them.